A developer who uses Claude to write technical articles may find that the output mentions being an AI, uses too many emojis or has a cringey tone. The usual reaction is to add prohibitions to the prompt, and over time the list grows long. Even so, Claude sometimes breaks those rules, however many are added. These failures are constraint violations, and piling more "DO NOT" instructions into one prompt does not reliably remove them.